Eligible for zero data retention and offered on Foundry are two separate properties of a Claude feature, and each has its own lookup. Foundry's feature support list tells you whether Claude in Microsoft Foundry offers the feature at all. A list of exclusions tells you what the arrangement leaves out. The mark of eligibility comes from Anthropic's feature eligibility table, which determines what legacy zero data retention (Legacy ZDR) covers on an Azure subscription where Anthropic has enabled it.